An engineer at a university research computing office is writing a thin HTTP wrapper for a few administrative calls. For each call she records which headers the wrapper must always attach and which a caller may skip. She has reached the one that reads how Claude Code settings are served to members.

That call is the Claude API's Get Claude Code Managed Settings Configuration endpoint, `GET /v1/organizations/claude_code/managed_settings/configuration`, and its two Anthropic headers differ. `anthropic-version` is an optional string. `anthropic-beta` is an array of beta values, and it has to contain `ce-claude-code-managed-settings-2026-10-06`; leaving it out returns `404`. A request that sends both looks like this:

```bash
-H 'anthropic-version: 2026-10-21' \
-H 'anthropic-beta: ce-claude-code-managed-settings-2026-10-06'
```

So her wrapper models the beta header as a list that always includes this value. The endpoint is in beta, limited to Claude Enterprise organizations, and takes an organization-level Admin API key with the `read:claude_code_managed_settings` scope.